**Finding which change was refused after a concurrent Workspace change**

When the beta Workspaces API on the Claude platform refuses a change because another request changed the Workspace, the error details say which request field was affected. That name arrives in `field`, next to `error_code: "workspace_changed_concurrently"`. Only `"inference_data_privacy.human_review"` is documented for it, though the API may return different values too. The object holding both members is `BetaWorkspaceChangedConcurrentlyErrorDetails`.